Three teams at a car-rental company are adding Claude to their services: the pricing backend in Java, the fleet tracker in Go, and the customer site in TypeScript. Each team has begun sketching its own code to show replies as they arrive, resend failed requests and interpret failures.

Anthropic's client SDKs for the Claude API make that work unnecessary. An SDK is a library that wraps the API in a language's own style, and these come with streaming, retries and error handling built in. They are available for Python, TypeScript, C#, Go, Java, PHP, Ruby and Rust, and the Rust SDK is in beta. The Java team adds `implementation("com.anthropic:anthropic-java:3.27.0")`, the Go team runs `go get github.com/anthropics/anthropic-sdk-go/v2`, and the TypeScript team runs `npm install @anthropic-ai/sdk`.